Fans of a long-running fantasy series ask a lore bot short questions, and each one goes to Claude with a huge encyclopedia of characters and places attached. Spending climbs with every question, even though the encyclopedia never changes. The developer was about to cut it down to save money.

Prompt caching in the Claude API fits this case. It caches large context, such as a long system prompt or document, to reduce costs, with savings of up to 90%. With the Python SDK, the recommended way to turn it on is a top-level `cache_control`:

```python
import anthropic

client = anthropic.Anthropic()
response = client.messages.create(
    model="claude-opus-5-6",
    max_tokens=16000,
    cache_control={"type": "ephemeral"},
    system=encyclopedia_text,  # the long, unchanging lore
    messages=[{"role": "user", "content": "Who founded the river city?"}]
)
```

One condition applies: the cache is a prefix match, so the encyclopedia must stay byte-identical, because any change invalidates everything after it.